**Q: I accidentally deleted `releaseChannel` from our Claude Desktop config and devices jumped to a newer version. If I put `staggered` back, will they roll back?**

They won't. Because `stable` is the default release channel, removing `releaseChannel` has the same effect as switching from `staggered` (the slower channel) to `stable`: the device updates to a newer release. Setting the key only in a place where the device doesn't read it does the same thing. Setting `staggered` again doesn't move the device back to the older release.

Once you restore `staggered`, those devices are ahead of the current `staggered` release. They get no updates until `staggered` passes the version they have installed.